The security-guidance plugin in Claude Code is the in-session companion to Code Review. The two work at different stages: the plugin runs while Claude is coding and reduces the number of security issues that reach a pull request, while Code Review runs on pull requests and catches the issues that do arrive there. The plugin's scope is the changes Claude is writing. Scanning code you already have is a separate job that it does not cover.